**Code that blocks until an interrupted session settles**

Waiting for a Claude Managed Agents (beta) session to go idle after you interrupt it works in the usual case and can stall in one case. Normally your `user.interrupt` shows up on the stream after it is applied, and the turn closes with the same stop reason as a naturally finished turn. With workflow runs open, all of them survive the interrupt, and an actively running one can hold the session in `running`. The signal your code expects, `session.status_idle` with a `stop_reason.type` of `end_turn`, might then never be emitted for that interrupt.